# Decision guide: matching a symptom to a debt category

The `tech-debt` skill, part of the Engineering plugin in Anthropic's GitHub repository anthropics/knowledge-work-plugins, pairs each category of technical debt with a risk. Reading those pairings backward gives a way to go from a problem that a team is seeing to the kind of debt worth inspecting. This guide covers five of the skill's categories.

**Are bugs frequent, or is development slow?** Those are the risks the skill attaches to code debt. Look for duplicated logic, poor abstractions and magic numbers.

**Are regressions shipping?** The skill ties that outcome to test debt. Its examples are low coverage, flaky tests and missing integration tests.

**Is the worry security vulnerabilities?** Dependency debt carries that risk. Check for outdated libraries and for dependencies that are unmaintained.

**Is onboarding painful?** Onboarding pain is the risk listed for documentation debt, which covers missing runbooks, outdated READMEs and tribal knowledge.

**Are there incidents, and is recovery slow?** The skill assigns both to infrastructure debt. The signs it names are manual deploys, no monitoring and no IaC (infrastructure as code).

## Two close calls

The word "outdated" appears in two categories. An outdated library is dependency debt, whereas an outdated README is documentation debt.

The word "missing" does the same. Missing integration tests count as test debt, and missing runbooks count as documentation debt. In both cases the thing that is outdated or missing decides the category, and the category indicates the risk.